The conversation view in Claude owns vertical scrolling on mobile touch devices. For an MCP App rendered inline, meaning within the flow of the chat, a vertical pan gesture that starts inside the app goes to the conversation scroll and not to the app's content. This keeps a tall widget from trapping the user. Taps work normally, and so do horizontal gestures like swiping a carousel or panning a map.